Six steps take each part of a document from placeholder to finished text. Claude asks what to include, brainstorms options, has the user curate them, checks for gaps, writes a draft and then refines it. Their names are Clarifying Questions, Brainstorming, Curation, Gap Check, Drafting and Iterative Refinement. This per-section cycle belongs to Stage 2, "Refinement & Structure", of the doc-coauthoring skill that Anthropic publishes in the anthropics/skills GitHub repository.